**A one-line HTTP migration for the Claude Python SDK 1.x**

Consider this 0.x module, where `httpx` serves no purpose beyond configuring Anthropic's Python SDK:

```python
import httpx
from anthropic import Anthropic, DefaultHttpxClient

client = Anthropic(
    timeout=httpx.Timeout(60.0, connect=5.0),
    http_client=DefaultHttpxClient(proxy="http://proxy.example", transport=httpx.HTTPTransport(retries=1)),
)
```

Under `anthropic` 1.x the timeout and transport objects must come from `httpx2`, the API-compatible fork of `httpx`. Every reference can stay as written if the first line becomes `import httpx2 as httpx`, which points the name `httpx` at the new package within that module.